**Q: I keep hearing about "Skills" for Claude. What are they, exactly?**

Agent Skills, which Anthropic often shortens to Skills, are folders. Each one holds instructions, scripts, and resources that Claude can load when it needs them, and the purpose is to make Claude better at a specific task. Anthropic's examples are working with Excel and following an organization's brand guidelines.

You may have seen them in action before they were announced. Claude apps were already using Skills behind the scenes to create files such as spreadsheets and presentations. What the launch changed is that users could build skills of their own and use them across Claude apps, Claude Code, and the API.